**`managed-agents-2026-04-01` in List Vaults requests**

`managed-agents-2026-04-01` is the value that Anthropic's example requests for the beta List Vaults endpoint (`GET /v1/vaults`) put in the `anthropic-beta` header. Those requests pair it with `anthropic-version: 2026-10-21`. The same two headers appear in the examples for all three platforms: the Claude API, Claude Platform on AWS, and Google Cloud (Anthropic managed).

```bash
-H 'anthropic-version: 2026-10-21'
-H 'anthropic-beta: managed-agents-2026-04-01'
```